**Is the JSON a tool's input or the final answer?**

That question decides how to rewrite a forced tool call for a Claude model that rejects `tool_choice: {"type": "any"}` and `{"type": "tool", "name": "..."}`. An extraction app that forced a call only to receive its reply as fixed-shape JSON wants the response constrained, which is the job of structured outputs. A booking app that needs schema-valid inputs for the tools it runs has a different goal, met by strict tool use. In both rewrites the forced setting gives way to `auto`.